# Decision guide: which Claude organization control do you need?

In a Claude Team or Enterprise organization, plugin availability decides which plugins members can use in claude.ai and Cowork. An Owner sets each plugin to hidden, available for members to install, installed for everyone, or required under **Organization settings > Plugins & skills**. Four neighboring areas are controlled separately from that setting: connectors, Claude Code policy, monitoring, and directory submissions.

| Your goal | Where it is controlled |
| :- | :- |
| Decide who gets a plugin in claude.ai and Cowork | Plugin availability in **Plugins & skills** |
| Choose which connectors members can add | **Organization settings > Connectors** |
| Set plugin policy for the Claude Code command line | Claude Code managed settings |
| Export members' Cowork activity | Monitoring, which sends it to your OpenTelemetry collector |
| Get a plugin listed publicly in the directory | The developer portal |

**Connectors.** The page at https://claude.ai/admin-settings/connectors also covers connectors that come bundled with a plugin. When the question is whether members can add a plugin's bundled connector, go to that page and not to the plugin's availability.

**Claude Code.** Managed settings do three plugin jobs for the command line: they allowlist marketplaces, force-install plugins, and turn account sync on or off.

**Monitoring.** Choose it when the destination is your own OpenTelemetry collector and the data you want is what members do in Cowork.

**Directory submissions.** A plugin is submitted for a public listing through the developer portal. The **Directory** item in organization settings opens that portal for members who have permission to submit.